**When does my code get control inside the Claude SDK tool runner's loop? I want to look at Claude's reply before another request goes out.**

Your code runs once per iteration, between API calls. The tool runner, a beta SDK helper that automates the loop of tool calls and results, repeats four steps in a fixed order. It first sends a request to the Messages API built from its current state. It then yields the response message to your loop body. Your body runs next, and there you can read the message and, if you like, change the runner's state ahead of the following call. Finally, once your body returns, the runner checks whether you altered its message history and decides how to proceed.